**Troubleshooting: wrong task and retry status in a TypeScript Agent SDK interface**

*One subagent's retry badge disappears when a different subagent reports progress.* The badge, built from the `subagent_retry` field of `tool_progress` messages (Agent SDK v0.3.214 or later), is probably stored under `tool_use_id`. Subagents launched in parallel from a single assistant turn share that ID. Store it under `parent_tool_use_id`, which differs for each subagent.

*The badge vanishes while the subagent is still waiting.* There are two mistakes to check. The handler may clear on frames with `heartbeat: true`, which signal liveness only and should leave the badge in place. It may also clear once `attempt` reaches `max_retries`, although persistent retry can push `attempt` past that number. The correct triggers are the tool's result message, or a later `tool_progress` for that `parent_tool_use_id` lacking both `subagent_retry` and `heartbeat: true`.

*A resumed subagent shows as finished while it is running.* A late message from the earlier run may have overwritten the display. Compare `run_id` values (Agent SDK v0.3.292 or later) as plain strings: within one task they sort in start order, so a `run_id` sorting before the displayed run belongs to an earlier run. Do not parse the value in any other way. Messages without `run_id`, such as the `task_notification` a resumed session emits to close a task begun by the earlier process, are attributed by `task_id`.

*A task still shows as foreground after moving to the background.* Claude Code sends no second `task_started` message. The new `is_backgrounded` value arrives in a `task_updated` message. The field (Agent SDK v0.3.238 or later) is set on `"local_agent"` and `"local_bash"` tasks. `false` means the launching tool call stays blocked until the task finishes or is backgrounded, and `true` means background execution, which a resumed subagent always reports.